Starting a meeting as the host through the React Native wrapper of the Zoom Meeting SDK involves a ZAK token. The wrapper accepts that token in its `startMeeting` call, under the name `zoomAccessToken`. A developer who sees `zoomAccessToken=ZAK` in the guidance of the Zoom plugin (the Claude plugin at `partner-built/zoom-plugin` in `anthropics/knowledge-work-plugins`) is therefore looking at the token for host start, which differs from the Meeting SDK JWT given to `initSDK`.